At month end, an IT manager named Rashid has to enter the exact amount that his organization spent on automated code reviews into the accounting system. He has a screenshot of the usage dashboard and is about to type in the figure from it.

He should use the Anthropic bill instead. Cost figures on the Claude Code Review analytics dashboard at claude.ai/analytics/code-review can differ from the invoice. The **Repository breakdown** costs, for instance, are estimates at list price, before discounts or credits, and cover only reviews that Claude posted on a pull request. Invoice-accurate Code Review spend is found on the Anthropic bill.

Code Review costs appear on that bill even if the organization uses Amazon Bedrock, Google Cloud's Agent Platform, or Microsoft Foundry for other Claude Code features. Rashid can keep using the dashboard to monitor spend during the month.